**Reading compliance review notices from Python**

A developer who wants to see compliance review notices through the Anthropic Python SDK has one way to reach them, which is to list them. No method fetches a single notice by ID. The listing comes from GET /v1/compliance/review/notices, and the results arrive as `BetaComplianceReviewNotice` objects inside a `SyncPageCursor`. This is a beta feature, so the path starts at `client.beta`, and the method to call is `client.beta.compliance.review.notices.list`.

```python
page = client.beta.compliance.review.notices.list(**params)
```